Priya runs the backend for a small translation app built on the Claude API. Her servers send requests from a handful of fixed network addresses, and she wonders whether she can tell Anthropic's platform to accept her organization's keys only from those places.

Since November 5, 2026, she can. On that date Anthropic announced a beta feature that lets organizations set up their own IP allowlist in the Claude Console. An IP allowlist is a list of network addresses from which requests are accepted, and requests to covered services from addresses not on it are refused.

The setting appears on the Security page of the Claude Console, where the allowlist is turned on and the allowed addresses are listed. The announcement names two account types, Enterprise and API, so Priya's API organization is included. The feature was released in beta.